Grant proposals run long, and a nonprofit's drafting agent sometimes stops mid-answer when Claude reaches the output limit. Its C# developer has a second concern: nothing caps how many rounds of tool calls a single request may trigger. He considers rebuilding the loop by hand to get both controls.

The tool runner, the beta helper in the C# SDK and six others that automates the call-API, run-tools, return-results cycle, covers both. It supports per-turn retries and parameter changes, so when a turn comes back truncated he can raise `max_tokens` and re-run that turn. For the cap, `max_iterations` bounds the whole loop.

Both controls are used through the SDK helper while it iterates: each iteration yields the assistant message before the tools run, which gives his code a place to notice the truncation and intervene.